`sdk/x64/` is the folder that holds the Zoom SDK files in the `videosdk-windows-dotnet-quickstart` project layout, as shown in the Zoom plugin's guide "SDK Wrappers and GUI Integration" in Anthropic's knowledge-work-plugins repository. It has three subfolders: `h/` for the C++ headers, `lib/` for the static libraries (`.lib` files) and `bin/` for the runtime DLLs (`.dll` files).